**Q: I'm new here and confused about ownership. When we attach a client's own bucket to their user profile for EFS, whose bucket is it as far as the rules go, and who receives the misuse reports?**

In Enterprise Frontier Safeguards (EFS, in beta) on Claude Models on Google Cloud (Google managed), a Google Cloud project can hold EFS buckets for only one organization. Under that rule, a bucket that your platform sets on an end customer's user profile counts as yours, even though the customer holds it. Their project then can't also hold EFS buckets for another organization.

The reports are called Safety Cases, and they appear when automated review finds possible misuse. For a customer who holds their own key and bucket, Safety Cases go to their bucket.